**My coordinator spawned a researcher and its turn moved on without any findings. Did the delegation silently fail? (Claude Managed Agents)**

Most likely it worked as designed. In a Managed Agents multiagent session (beta), spawning returns immediately. The subagent goes off to work in its own thread, a context-isolated event stream in the shared container, and its report reaches the coordinator in a later turn, not as the result of the spawn.

Threads run in parallel, so a coordinator can hand out several tasks and collect the reports afterwards. Write the coordinator's `system` prompt with that timing in mind: steps such as merging findings or writing the final summary belong after the reports have come in. Your client code doesn't change, since it still creates one session and reads one stream.